**Q: What does `POST /v1/user_profiles/{id}/unlink` remove, exactly? Just the connection I stored?**

It removes more than that: it ends every connection of your app on that user profile. This Claude API endpoint on `api.anthropic.com` serves Linked billing, part of the Claude Platform OAuth beta. You put the profile ID in the path and send your app's client ID in `oauth_app_id`, authenticated as your operator service account with the beta header `user-profiles-search-2026-08-30`.

The connections it ends are the same ones that a revocation request to `auth.claude.com` ends when sent with `user_profile_id`. The response has `revoked_connection_ids`, which is empty if no connection was active. To end a single connection, send a revocation request with `connection_id` instead.